**Briefing: the Unify plugin for Claude**

Unify is a plugin in the Claude marketplace, listed at claude.com/marketplace/plugins/unify. Its purpose is to let a user find, enrich, and sequence prospects from 40+ data sources, and to do so in one chat. The listing carries an "Add to Claude" link.

*What it covers.* With Unify connected, a user can run outbound, the work of reaching out to prospects, from end to end in Claude. The listing describes four activities. The user builds target lists. Contacts on those lists are enriched, which here means adding verified emails and phone numbers. Personalized sequences are drafted for the outreach. Finally, all of it is synced back to the user's CRM (customer relationship management system).

*How far it searches.* According to the listing, Unify searches 1.1B+ people and 65M+ companies across 40+ data providers. These figures are the listing's own claims, and each is given as a lower bound, marked with a plus sign.

*What it reports.* The plugin also handles questions about results. After the outreach is set up, a user can ask what is working, and the listing names three subjects for such questions: reply rates by sequence, rep activity, and conversion.

*In short.* Unify's listing describes two kinds of use. One is doing the outbound work: lists, enrichment, sequences and CRM sync. The other is reviewing how that work performs, by sequence, by rep activity and by conversion.